Readable text copies of flagged prompts and responses, Safety Cases, and encrypted copies of prompts and responses (called records) can all be stored in the bucket of a platform that offers Enterprise Frontier Safeguards (EFS, beta) to its end customers on Google Cloud. The bucket holds this set when the `anthropic_cms` Terraform module block in `main.tf` retains the following setting, which is what allows the platform to review possible misuse:

```hcl
contents = "records_transcripts_cases"
```